**Fewer check-ins for better results per token**

How often a coding product makes its users step in is a design choice with consequences. An agent that receives one user turn and works asynchronously can spend tokens and behave differently from one that converses synchronously over many turns. To get the most performance and token efficiency from Claude Sonnet 5, a product should require fewer human interactions and offer autonomous features, for instance an auto mode.